**I assumed the Claude API would notice my app is already traced and slot its OpenTelemetry spans underneath. Why do they sit at the top level instead?**

That is the default. The spans that the Claude API emits for model requests and tool use go into traces of their own until you connect them. The link is the W3C `traceparent` header: the API reads trace context from that header on each request and uses it to nest its spans under yours. With the Anthropic SDK, set up SDK tracing and make the call inside one of your spans, and the SDK writes the header. With any other client, copy the current span's trace context into the request headers yourself. Check the header's sampled flag too, because the API emits no span for the request when it is off.